**What order do events go in when a custom tool needs approval?**

*In Claude Managed Agents (Python SDK), I got an `agent.custom_tool_use` event with `evaluated_permission` set to `"ask"`. Can I run the tool and send the result once my user clicks yes?*

There is one step in between. Collect the decision, send it as a `user.tool_confirmation`, and only for an approved call run the tool and send its result:

```python
approved = approved_by_user(event.name, event.input)
client.beta.sessions.events.send(
    session.id,
    events=[{
        "type": "user.tool_confirmation",
        "tool_use_id": event.id,
        "result": "allow" if approved else "deny",
    }],
)
if approved:
    client.beta.sessions.events.send(
        session.id,
        events=[{
            "type": "user.custom_tool_result",
            "custom_tool_use_id": event.id,
            "content": [{"type": "text", "text": call_tool(event.name, event.input)}],
        }],
    )
```

The confirmation goes out for either answer. A rejection ends there, with no tool run and no result. Both `approved_by_user` and `call_tool` are functions that you supply.